**Questions and answers on the Valuation Reviewer plugin's analysis skills**

*What is Valuation Reviewer?*
It is a plugin that appears in the Claude marketplace on claude.com. It ingests GP packages, runs the valuation template and stages LP reporting, where GP means general partner and LP means limited partner.

*Which skill in the plugin shows whether a portfolio company is on plan?*
That is the job of portfolio-monitoring, which tracks and analyzes portfolio company performance against plan. It extracts key performance indicators (KPIs), flags variances to budget and produces summary dashboards.

*What files does portfolio-monitoring read?*
It ingests financial packages issued monthly or quarterly, in Excel or PDF form.

*Which skill handles return sensitivities?*
The returns-analysis skill builds quick IRR/MOIC sensitivity tables for evaluating private equity (PE) deals. IRR is internal rate of return, and MOIC is multiple on invested capital.

*Which assumptions does returns-analysis vary?*
It models returns across scenarios for entry multiple, leverage, exit multiple, growth and hold period.

*How do the two skills differ?*
The portfolio-monitoring skill measures a portfolio company's reported financials against budget and plan. The returns-analysis skill models possible returns on a deal under different scenarios. Someone holding a company's quarterly PDF package and asking where it departed from budget needs portfolio-monitoring. Someone asking how a lower exit multiple or a longer hold period affects IRR and MOIC needs returns-analysis.